**Q: My repo's SessionStart hook installs packages, which is great in Claude Code cloud sessions but annoying on my laptop. Can the script tell where it's running?**

Yes, through the `CLAUDE_CODE_REMOTE` environment variable. A SessionStart hook runs after Claude Code launches in both local and cloud sessions, so the script it calls has to make the distinction itself. The cloud session's VM carries `CLAUDE_CODE_REMOTE` with the value `true`, and the variable is never `true` locally. Put the check ahead of the install commands:

```bash
#!/bin/bash

if [ "$CLAUDE_CODE_REMOTE" != "true" ]; then
  exit 0
fi

cd "$CLAUDE_PROJECT_DIR" || exit 1
npm install
exit 0
```

On your laptop, the script exits before installing anything. In a cloud session, it moves to the repository root and installs.